# Three teams, three certificate choices for an MCP tunnel: case studies

Every Claude Enterprise MCP tunnel deployment has to give its proxy, `mcp-proxy`, a server certificate from a certificate authority (CA) that the tunnel trusts. There are three ways to get one. They are considered in a fixed order, and the first that fits wins.

**Team A wants the CA key kept out of the deployment.** The first option, your own server certificate, fits, so Team A stops there. The cost is ongoing work: the team creates a dedicated CA, issues the certificate, and renews it.

**Team B's host has no access to `api.anthropic.com`.** Team B accepts a CA key in the deployment, so the first option doesn't apply. The second, your own CA, covers deployments that can't have a setup token or can't reach `api.anthropic.com`. Team B creates the CA, and its key sits in the deployment.

**Team C has neither constraint.** It falls through to the third option, a setup token. The stack's setup component creates both the CA and the certificate, then adds the CA through the tunnel certificate API, which is in beta. Here too the CA key is in the deployment.

Teams A and B are using "your own certificates", so their Owners skip the setup token step. Team C's engineer asks an Owner for one. The Owner clicks **Create setup token** under **Setup tokens** in claude.ai, enters a name, and copies the token, which appears only once. The install is three days away and the token would expire after 1 day by default, so the Owner picks 7 days under **Expires in**. Whoever holds that token can add or revoke a CA on the tunnel.